**Once the Agent Proxy is set up, everything goes through it, right?**

*I'm about to apply the outbound lockdown to our self-hosted Claude Code runners and want no surprises.*

Not everything. The runner egress rule allows the runner's user to reach only the proxy's address and port, so plan ahead for traffic that skips the proxy. Review these four areas:

* the orchestrator
* its `spawn-runner` hook
* lifecycle hooks
* pushes that the runner makes with your own git credentials

Here is a concrete case: on a runner without Anthropic-managed git, a `checkout` hook's own clone skips the proxy, and the egress rule blocks it. The self-hosted Agent Proxy is in public beta.